# Worked example: following a credit across two Claude invoices

This example concerns a Claude Pro, Max, or Ultra plan purchased on the web. Letters stand in for prices.

**The plan change.** A subscriber changes plans in the middle of a billing cycle. Let N be the cost of one cycle of the new plan and R the value remaining in the current cycle of the old plan.

- When N is larger than R on an upgrade, the immediate invoice charges the difference: one full cycle of the new plan, less the prorated value left in the old one.
- For some mid-cycle plan changes, N is smaller than R. The excess from the old plan is then stored as a credit on the account, and Anthropic uses it automatically to pay towards future invoices.

Suppose the second case applies and the account now holds a credit.

**The later invoice.** Three items on it need reading together.

1. *Tax* is calculated from the billing address. That address is taken from the address on the payment method.
2. *Applied balance* shows that credit already on the account paid for part or all of this invoice. Call that amount A. The line is not a fresh charge, and it is not a discount on the invoice either.
3. *Amount due* is what the payment method was charged. With an invoice total of T:

```
Amount due = T − A
```

If the stored credit covers only part of T, the payment method pays the rest. If it covers all of T, the subtraction leaves nothing due.